**Q: Why count output tokens when deciding to compact? And what if the summary call comes back empty-handed?**

The reply you just received is sent in the next request, so it belongs in the total. This Python step for Claude's on-demand compaction (beta) runs after each turn, using the conversation's model and system prompt:

```python
conversation_tokens = response.usage.input_tokens + response.usage.output_tokens
if conversation_tokens > COMPACT_AT_TOKENS and turn < len(QUESTIONS):
    summary = client.beta.messages.create(
        model="claude-opus-5-6",
        max_tokens=16000,
        system=SYSTEM,
        betas=["compact-2026-09-04"],
        messages=history,
        compaction={"type": "summarize"},
    )
    if summary.stop_reason == "compaction":
        history = [{"role": "assistant", "content": summary.content}]
```

Set `COMPACT_AT_TOKENS` near your real input budget; the `turn` check skips compaction when no entry of `QUESTIONS` is left to ask. `history` is overwritten, never appended to, and only when the stop reason is `"compaction"`. Otherwise the loop keeps its history and tries again after the following turn. With prompt caching, also add `cache_read_input_tokens` and `cache_creation_input_tokens`.